# Pointing a Rust MCP client at a local stand-in for the API

To send model requests to a local stand-in rather than the default endpoint, the Rust client from the MCP (Model Context Protocol) "Build an MCP client" tutorial (2026-07-28 docs version) needs no code change. Its `request_model` method picks the base URL from the environment first and falls back to the `ANTHROPIC_API_BASE` constant only if nothing is set there. Requests are then posted to `/v1/messages` under whichever base was chosen.

```rust
std::env::var("ANTHROPIC_BASE_URL").unwrap_or_else(|_| ANTHROPIC_API_BASE.to_string())
```

The variable to set for the override is `ANTHROPIC_BASE_URL`.